On Claude Models on Google Cloud (Anthropic managed) and on Claude Platform on AWS, revoking or disabling a customer-managed key (CMEK) usually leads Anthropic to email the person who completed your organization's setup. That person is contacted instead of the members who can manage encryption keys, who are the usual recipients on Claude Platform otherwise. A CMEK is a key held in your own key management service that Anthropic uses to encrypt your data; Enterprise Frontier Safeguards (beta) is one route to it.